**`when` (Claude Cookbook content moderation rule language)**

`when` is the condition in a rule that describes the violation. In the Claude Cookbook guide "Content policy enforcement with Claude", a rule that fires means the policy was breached, which follows the convention of linters and firewall rules, and traces read "fired because X". A required element is therefore expressed as a negation. The guide's synthetic helpline rule fires when the number is not found in the disclaimer text:

```json
"when": {
  "not": {"field": "disclaimer_text", "op": "regex", "value": "1-800-GAMBLER"}
}
```